**We've been iterating on a skill for a while and have old versions we no longer want. How do we remove one with the Claude platform's API?**

Use Delete Skill Version, one of the five version operations in the Claude platform's beta Skills API. It is a `DELETE` request addressed to the specific version:

```
DELETE /v1/skills/{skill_id}/versions/{version}
```

The URL names both the skill, through `{skill_id}`, and the version to delete, through `{version}`. Get Skill Version uses an identical path with the `GET` method. To see a skill's versions before deleting one, call List Skill Versions with `GET /v1/skills/{skill_id}/versions`.